Rosalind is building a desktop assistant that connects to many third-party tool servers. Before her app sends any real work to an unfamiliar server, she wants answers to three questions: which protocol versions does it speak, what can it do, and what does it call itself?

The Model Context Protocol (MCP) specification version 2026-07-28 has a method for exactly this, named `server/discover`. A client can send it ahead of every other request, and the server replies with its supported protocol versions, its capabilities, and its identity.

Rosalind's app reads the versions from `supportedVersions`, the features from `capabilities`, and the software's name and version from `_meta['io.modelcontextprotocol/serverInfo']`. That last value is whatever the server reports about itself, and the protocol does not verify it, so she shows it on screen and in logs and keeps it out of security decisions.